A florist's gift-card generator trims and wraps whatever greeting Claude writes. To check that logic, the developer was about to stand up a fake web server that imitates the Claude API's responses.

Anthropic's Rust SDK (in beta) ships a mock for tests, enabled as a development dependency:

```bash
cargo add --dev anthropic --features test-util
```

Using it takes three steps: create the mock, queue a reply, and get a client from it.

```rust
let api = anthropic::transport::mock::MockHttpClient::new();
api.push_message(Message::mock("Hi"));
let client = api.client();
```

`Message::mock("Hi")` builds the canned reply, and `push_message` puts it in the queue. The value from `api.client()` is what the test passes to the gift-card code in place of its normal client. Replacing `"Hi"` with an overlong greeting lets the developer exercise the trimming on known text.